**Q: Going by the name, I assume the AI Agents for GoHighLevel plugin for Claude can only touch bots. So my contacts, calendars and invoices are out of reach?**

That assumption is mistaken. The plugin's listing in the Claude plugin marketplace says you get all MakeBox tools for GoHighLevel, not only the ones for AI agents. By the listing's count, that comes to more than 700 actions. The areas it names are contacts, conversations, calendars, deals, workflows, invoices, emails and social posts, and it says there are more beyond those. Contacts, calendars and invoices, the three you asked about, all appear on that list. The plugin's `more-gohighlevel-tools` skill is the one that reads or changes parts of GoHighLevel other than AI agents.